# Questions and answers: Claude Code on Linux machines

**Which Linux versions are in Claude Code's system requirements?**
Ubuntu 20.04 or newer, Debian 10 or newer, and Alpine Linux 3.19 or newer. A Debian 9 machine falls below the minimum.

**What about the non-Linux computers on the same team?**
Macs need macOS 13.0 or later. Windows machines need Windows 10 version 1809 or later, or Windows Server 2019 or later.

**What is the recommended way to install on Linux?**
The native installer, which also keeps Claude Code current through automatic background updates. The command is identical on Linux, macOS and WSL:

```bash
curl -fsSL https://claude.ai/install.sh | bash
```

**Does that command work on a fresh Alpine system?**
Not right away. It requires `bash` and `curl`, and Alpine includes neither by default, so it fails with a `not found` error until both are installed.

**Can a system package manager do the job instead?**
Yes. On Debian, Fedora, RHEL and Alpine, Claude Code can also be installed with the apt, dnf or apk package managers.

**How is a session started afterwards?**
Open a terminal in the project to be worked on and run one word:

```bash
claude
```

Claude Code then opens an interactive session in that terminal.